**Is there a sample showing how the ticket-deflector skill handles an angry customer who wants their money back?**

Yes. The ticket-deflector skill belongs to Anthropic's Small Business plugin, which lives in the GitHub repository anthropics/knowledge-work-plugins, and it ships with a worked example at `reference/examples/respond-refund-request.md`. The example uses made-up sample data. A customer emails that a product arrived damaged and asks for a full refund. The business owner forwards that email and says "answer this customer." In the sample, the customer is Sarah M., who ordered a cutting board set that arrived cracked and gives the order number PP-3847-XXXX. The example then follows the request from the first lookup to the final report.